Before shipping a graph-building demo, an engineering lead asks how the team knows that last week's prompt edit was an improvement. So far the developers have only skimmed a few outputs.

The Claude Cookbook guide "Knowledge graph construction with Claude" includes an evaluation harness in its `evaluation/` directory that supplies a feedback loop for moving from demo to production. The team changes the extraction prompt, reruns the scorer and watches how F1 moves. F1 combines precision and recall, measured against a hand-labeled gold set. The standalone script runs from the repo root:

```
uv run python capabilities/knowledge_graph/evaluation/eval_extraction.py
```

Besides entities, the script scores relations. It matches them on (source, target) pairs and ignores predicate wording, so the team should read its relation recall as an upper bound.